The operations lead of a corporate legal department is sorting possible Claude add-ons by purpose. She wants to know which ones are meant only for looking things up and which are also meant for drafting and automated processes. Lawstronaut, a plugin in the Claude marketplace that connects Claude to a Model Context Protocol (MCP) server for legal data, claims both roles. Its listing says it is "Built for AI-powered legal research, compliance workflows, and enterprise automation." It also names four things users can do with the data: "Research, draft, automate compliance, and build legal AI workflows." On her chart, then, Lawstronaut belongs under research, drafting and automation, going by the listing's own description. She can connect it with the "Add to Claude" button on its marketplace page.